**Five questions about effort and thinking, answered with Claude Sonnet 5.5**

*If I raise `effort`, have I turned thinking on?*
The two are separate Claude API parameters. `thinking` decides whether Claude reasons in thinking blocks ahead of its answer. `effort`, set as `output_config.effort` in the Messages API, decides how much work goes into the entire response.

*What is adaptive thinking, and where does effort come in?*
Adaptive thinking is the mode in which Claude itself determines when to think and how much. It is the default on Claude Sonnet 5.5. Effort and prompting both steer it, and in this mode the effort level influences how often thinking happens and how deep it goes.

*Can I write `"effort": "adaptive"`?*
No. The word `adaptive` names a thinking mode, so it must not be passed as an effort value. Claude Sonnet 5.5 accepts five effort levels: `low`, `medium`, `high`, `xhigh` and `max`.

*Will every request include thinking at a high level?*
There is no such guarantee. With adaptive thinking, Claude Sonnet 5.5 thinks more readily and for longer as effort rises, and at lower levels it can answer simpler problems with no thinking at all. During a tool-use loop, a follow-up request that only processes tool results can skip thinking whatever the level.

*Does effort matter when no thinking happens?*
It does. Effort applies to every output token, including text, tool calls, function arguments and thinking when thinking is active. A response without thinking is therefore still shaped by the level, and lower effort means fewer and terser tool calls.